A platform administrator choosing among official Model Context Protocol (MCP) SDKs for his company wants concrete signals to check, beyond a repository's popularity. He also wants to understand why one SDK was moved to a different rank.

The MCP SDK Working Group's success criteria tell him what the group aims for. First, all official SDKs have a published tier under the SDK Tiering System and a passing conformance run on their default branch. Second, Tier-1 SDKs ship support for each released specification version within the timeline their tier requires. Third, tier advancement and relegation decisions are recorded with rationale in GitHub Discussions. These are goals the group measures itself against, so he should verify them per SDK: look for the published tier, check the default-branch conformance run, and search GitHub Discussions for the reasoning behind the tier change.